By default, a failing tool in Python's beta tool runner for the Claude API is reported straight to Claude. An application that wants to see each failure first can fetch the pending results on turns where `message.stop_reason == "tool_use"` and look for blocks with `is_error` set. Logging and carrying on, as below, leaves the error for Claude, while raising an exception stops the loop. The method that yields the `{"role": "user", "content": [...]}` dict is `runner.generate_tool_call_response()`.

```python
for message in runner:
    tool_response = None
    if message.stop_reason == "tool_use":
        tool_response = runner.generate_tool_call_response()

    if tool_response is not None:
        for block in tool_response["content"]:
            if block.get("is_error"):
                logger.error(f"Tool error: {json.dumps(block['content'])}")
```